**Confirming matches in the floor-view setup**

The Claude for Manufacturing floor-view setup, part of the `daily-production-report` skill, asks for a yes per match or per zone. A blanket "looks good" confirms the rows shown and no others. If one label could fit two assets, such as `Puma 3` against `DOOSAN-PUMA-03` and `DOOSAN-PUMA-07`, Claude is told to propose neither and ask which is meant. Drawings with more than about 12 machines are handled one zone at a time: show it, take the yes, save, move on. Zones left unanswered remain `proposed` and draw no figures.